**I want to sort tools into "can touch the internet" and "can't." Will the hook metadata do it?**

*My idea: `client` tools are local, `third_party` tools are networked.*

That mapping reads something into the data that isn't there. Inference hooks, which Claude Enterprise organizations use to have their own AI security server allow or deny requests, attach a `tool_info` object to every `tool_use` block in a tool call frame. The object answers one question: who runs or provides this tool? What the tool is able to reach is outside its scope. So a `type` of `"client"` or `"third_party"` tells you about the operator or provider, and your policy can't infer the tool's access from it.